**Want all chats in one project. Does `project_ids[]` work alone?**

*I'd also like a "previous page" button using `before_id`.*

Neither is available on its own. When you call the Compliance API chat list without `user_ids[]`, the query is organization-wide, and that form supports neither the `project_ids[]` filter nor backward pagination with `before_id`. You can only walk forward, passing `last_id` as `after_id`.

Both features exist only in the user-filtered form, where you pass 1–10 `user_ids[]` values from List organization users. That form always sorts by `created_at`. If you stay organization-wide, each chat's metadata includes `project_id`, which your own code can check. The endpoint is limited to Claude Enterprise organizations.